**If I delete the setup token Secret for my Claude Enterprise MCP tunnel, is the token dead? And should I strip the reference from my Helm values so upgrades don't break?**

No to both. Deleting the stored Secret is the right first step when you retire the setup token, the credential that lets setup add a certificate authority to the tunnel:

```bash
kubectl -n mcp-tunnel delete secret tunnel-setup
```

That command removes the cluster's copy and doesn't revoke the token. An Owner still has to revoke it under **Setup tokens** on the tunnel's page in claude.ai. As for your values, leave the install's `certificates.setupTokenSecret` in place, because later upgrades and syncs work without the Secret.